**`parent_tool_use_id` in Claude Code `stream-json` output**

`parent_tool_use_id` is a field on messages in the stream that `claude -p --output-format stream-json` produces. It identifies the run a message belongs to. Subagents, and skills that run in a subagent, contribute ordinary `assistant` and `user` messages to the stream, and this field says which of those runs each message came from. For messages in the main conversation, its value is `null`.